**When a skill should use pseudocode or parameterized scripts**

A task may have a preferred pattern, may tolerate some variation, or may behave differently depending on configuration. In those cases the suggested way to instruct Claude in a skill is with pseudocode or with scripts that take parameters. This setting sits between text-based instructions and specific scripts with few parameters, and the skill-creator guide in Anthropic's financial-services repository labels it medium freedom.